# Adding a log line to a Python Inference hooks server

An allow-everything server becomes more useful during development when it records what Anthropic sends. This Python version of an AI security server, the HTTPS service behind Inference hooks (Claude Enterprise organizations only), prints a summary of each prompt frame.

```python
import json
from http.server import BaseHTTPRequestHandler, ThreadingHTTPServer


class VerdictHandler(BaseHTTPRequestHandler):
    protocol_version = "HTTP/1.1"  # connection stays open between verdicts

    def do_POST(self):
        body = self.rfile.read(int(self.headers.get("Content-Length", 0)))
        frame = json.loads(body)
        if frame.get("type") == "prompt":
            source = frame["source"]
            print(frame["request_id"], frame.get("tenant_id"), frame.get("model"),
                  source.get("application"), source.get("client"))
        verdict = b'{"action": "allow"}'
        self.send_response(200)
        self.send_header("Content-Type", "application/json")
        self.send_header("Content-Length", str(len(verdict)))
        self.end_headers()
        self.wfile.write(verdict)


ThreadingHTTPServer(("", 8000), VerdictHandler).serve_forever()
```

`request_id` is an opaque per-frame value for correlation and matches the `webhook-id` header. Reading it from the body is handy early on, because the `webhook-*` signature headers arrive only after the organization has a signing secret. The headers present from the start are `Content-Type: application/json`, `User-Agent: anthropic-dlp/1`, `Accept-Encoding: identity`, and any custom request headers that the administrator configured.

`tenant_id`, the opaque organization identifier, and `model`, the public model identifier, can both be null, so `None` may appear in the output. Within `source`, `application` is the Claude product and `client` is the kind of app; a frame with `{"application": "claude-ai", "client": "web"}` ends its line with `claude-ai web`.

The handler verifies no signatures, so add verification before enforcing. Expose it at a public `https://` URL, for example behind a TLS-terminating reverse proxy on a host you control. A reverse-tunnel service is not supported.